A Claude data export is a downloadable copy of the data that an individual user's account holds. It is offered on the Free, Pro, Max, and Ultra plans. The export contains conversation data and the user data for the account, and it also contains any voice recordings the user has shared with Anthropic. Original files that the user uploaded to Claude are not part of it.